Three days after stopping partway through setup, a legal operations specialist comes back and expects to repeat everything he already explained about his team. With the ip-legal plugin from Anthropic's claude-for-legal repository, he runs the same command again:

```
/ip-legal:cold-start-interview
```

The cold-start-interview skill saves a partial configuration when a user pauses, marked with a `SETUP PAUSED AT` comment and `[PENDING]` markers on unanswered fields. When setup re-runs and finds that paused configuration, Claude is told to greet him: "Welcome back. You paused at [section]. Your earlier answers are saved. Pick up where we left off, or start over?" The choice is his. The skill also instructs Claude not to re-ask questions he has already answered.